**Which Claude API streaming format can contain several content blocks?**

A client that reads a Claude API stream may meet several content blocks of different types within a single response. The format that behaves this way is Messages streaming. Text Completions streaming is the less complex of the two. In the Claude Cookbook's RAG (Retrieval Augmented Generation) guide, dated July 2, 2024, one expected answer in the evaluation set named this ability to carry multiple, varied blocks as the key distinction between the formats.